A water utility's contractor has restarted the Kubernetes workload behind Claude's meter-reading tools, and the admin has confirmed that the new issuer is the right one. Some pods from before the restart are still listed. Is it time to try a request?

Not yet. On a Helm install of a Claude Enterprise MCP tunnel, switching to a certificate authority (CA) that setup added follows a fixed order. The rollout restart comes first, then an Owner confirms that the install's CA fingerprint matches the added CA. After that, wait until no old pod remains, and only then test the tunnel with a tool call. That test gates the last step, in which the old CA is revoked.

Argo CD and `kubectl apply` installs follow the Helm instructions wherever their tool has none of its own. Research preview tunnels need release 3.0.0 or later.